In December 2026, an administrator named Callum at a large publisher heard that editors could pick models in Cowork that his restriction used to keep out. Developers' terminals still behaved as before. A friend at a small agency reported no such change.

Their plans differ. The plan decides whether the `availableModels` allowlist in server-managed settings (those set in the admin console) limits Cowork, the agentic-work tab in the Claude Desktop app. On Team plans, like the friend's, claude.ai applies a non-empty list to Cowork. On Enterprise plans, like Callum's, claude.ai stopped applying the list on November 30, 2026, both to Cowork sessions and to conversations in the new unified Claude experience.

Claude Code outside Cowork still follows the list, which explains the terminals. To block a model in Cowork on Enterprise, Callum disables it in **Organization settings > Models**.